**Send then stream, or stream then send?**

*Claude Managed Agents, Go SDK. Which goes first?*

The stream goes first. This ordering is called the "stream-first" pattern: open the session's server-sent events (SSE) stream, and only then send the user message. The reason is that a stream carries nothing from before it opened. If you send first, the agent can emit events in the gap before you connect, and your stream will not deliver them.

```go
stream := client.Beta.Sessions.Events.StreamEvents(ctx, session.ID, anthropic.BetaSessionEventStreamParams{})
defer stream.Close()

if _, err := client.Beta.Sessions.Events.Send(ctx, session.ID, anthropic.BetaSessionEventSendParams{
    Events: []anthropic.BetaManagedAgentsEventParamsUnion{{
        OfUserMessage: &anthropic.BetaManagedAgentsUserMessageEventParams{
            Content: []anthropic.BetaManagedAgentsUserMessageEventParamsContentUnion{{
                OfText: &anthropic.BetaManagedAgentsTextBlockParam{Text: "List the failing tests"},
            }},
        },
    }},
}); err != nil {
    panic(err)
}
```

After the send, read events with `stream.Next()` and `stream.Current()`.